Mei, an engineering manager, is deciding which git tools to suggest to her team and likes to see how widely something has been adopted before she recommends it.

For Commit Commands, a plugin that handles committing, pushing and creating pull requests with AI-generated commit messages, the figure appears on its page in the Claude marketplace on claude.com. The listing showed 171,244 installs. That is the count displayed on the page when it was recorded. The same page also carries a "View source" link labeled as the plugin source. Mei notes the install count in her comparison next to the plugin's three commands, `/commit`, `/commit-push-pr` and `/clean_gone`.